**The "Inventory" tab and user-created skills**

The "Inventory" tab, found in Claude under Organization settings > Plugins & skills on Team and Enterprise plans, lists skills and plugins that users created or shared. For those items it displays metadata, sharing status, and scan status, where a scan is the check for malicious content offered on Enterprise plans. The tab doesn't show the contents of these user-created or user-shared skills and plugins.